**Q: Just checking: the search terms command in Windsor.ai for Search Ads waits for my OK before it adds negative keywords, correct?**

Correct. In the Windsor.ai for Search Ads plugin for Claude, the command is:

```
/search-terms
```

It finds search terms that spend without converting, and those terms are added as negative keywords after you approve. The command's description names two platforms, Google Ads or Microsoft Ads (Bing Ads). Yahoo! JAPAN Ads, which the plugin covers in other commands such as `/campaign-report`, is not named for `/search-terms`.